Any repository that a developer can clone is a valid target for a vulnerability scan that executes locally, on the developer's machine and within the current Claude Code session. Such a scan relies on the developer's existing Claude access. This is how the Claude Security plugin for Claude Code, a beta tool for vulnerability scanning and patch generation, performs its scans.